**If our traceability has gaps, I assume the Claude for Manufacturing inspection-to-capa chain only counts the parts it can actually trace. Right?**

No, it goes the other way. When traceability is incomplete, the `inspection-to-capa` skill in Anthropic's Claude for Manufacturing plugin instructs Claude to widen the suspect scope and to say why it widened. The skill forbids narrowing the scope to make the number look better. Gaps in the records therefore produce a larger scope with a stated reason attached. The suspect scope is also one of four things the quality owner confirms at Gate 1, the pause after the nonconformance report (NCR) is drafted at step 2. The other three are the finding, the cited requirement and the containment plan.